# Code review: a repository's Claude Code setup after 2.1.290

**Pull request under review:** it edits `.claude/settings.json` to turn on Claude in Chrome and to set `CLAUDE_CODE_DISABLE_ATTACHMENTS`, adds a skill with a `!` shell command, and tells contributors that `pyright` runs without prompts. These comments assume Claude Code 2.1.290 (October 5, 2026).

**Comment 1, Claude in Chrome.** Please remove this. That release stopped a project's settings files from turning on Claude in Chrome. Each contributor can enable it with the `--chrome` flag, the `/chrome` command or their own user settings.

**Comment 2, attachments.** This entry won't take effect from the repository. Version 2.1.290 removed the ability of both `.claude/settings.json` and `.claude/settings.local.json` to set `CLAUDE_CODE_DISABLE_ATTACHMENTS`, so moving it to the local file doesn't help. The shell, user settings and managed settings can still set it.

**Comment 3, the skill's shell line.** The `!` command contains a raw control character that was pasted in from a terminal. Skills and custom commands began refusing a `!` shell command with raw control characters in 2.1.290, with tab and newline as the only exceptions. The refusal message shows where the characters are, which makes them easy to delete.

**Comment 4, the note about `pyright`.** The statement is out of date. The release stopped treating `pyright` as a read-only command, and the Bash tool began asking for permission before running it. If the note also covers `ps`, mention that more forms of that command started asking for approval in the same version.